**Choosing when a GKE release moves to `v1beta1`**

Once a GKE cluster serves the `v1beta1` Agent Sandbox API, the `cma-sandboxes` chart for self-hosted Claude Managed Agents sandboxes adopts it at the next `helm install` or `helm upgrade`, and the dispatcher adopts it at its next start. An operator who wants to pick the moment can hold the release on the older version. The hold must be applied with `helm upgrade` before both versions are served, and it is lifted in step 1 of the migration (warm pool deletion, upgrade, dispatcher restart). The setting that does this is `gke.sandboxAPIVersion: v1alpha1`.